# Message flow in the Claude Agent SDK

A response from Claude is made of content blocks, such as a block of text or a tool call. In the Claude Agent SDK, for both Python and TypeScript, the default unit of delivery is the finished block: once Claude completes a non-empty block, the SDK yields a complete `AssistantMessage` for it. Incremental updates during generation require partial message streaming, which is off until you enable it.

Because Claude Code emits one `AssistantMessage` per non-empty block, a response containing some text followed by a tool call produces two of them. Each holds only its own block. The pair share a message ID, found at `message.message.id` in TypeScript and at `message.message_id` in Python.

When partial messages are enabled, stream events interleave with those complete messages in a fixed sequence:

```text
StreamEvent (message_start)
StreamEvent (content_block_start) - text block
StreamEvent (content_block_delta) - text chunks...
AssistantMessage - complete text block
StreamEvent (content_block_stop)
StreamEvent (content_block_start) - tool_use block
StreamEvent (content_block_delta) - tool input chunks...
AssistantMessage - complete tool_use block
StreamEvent (content_block_stop)
StreamEvent (message_delta)
StreamEvent (message_stop)
... tool executes ...
... more streaming events for next turn ...
ResultMessage - final result
```

The position of each `AssistantMessage` deserves attention. It lands after the block's `content_block_delta` events but ahead of that block's `content_block_stop`. Code that reaches `content_block_stop` has therefore already been handed the complete block. After `message_delta` and `message_stop` close the response, the requested tool runs, the next turn streams in the same manner, and a `ResultMessage` delivers the final result.